**Q: I'm new to the Claude API and working in Python. Could someone show me what the loop looks like for reading a tool's arguments while the response is streaming?**

Iterate over the stream and check each chunk's type. Chunks carrying tool arguments have the type `"input_json"`:

```python
for chunk in stream:
    if chunk.type == "input_json":
        print(chunk.partial_json)
        current_args = chunk.snapshot
```

Here `stream` is your streaming response. The events that match this check are `InputJsonEvent` events. `chunk.partial_json` holds the latest fragment of the argument JSON, and `chunk.snapshot` holds everything received up to that point. Regular text comes in separate `ContentBlockDelta` events, so this branch deals with tool arguments only.